Most slow tools in a hospitality group's assistant now reply immediately and deliver their output later. One doesn't fit: a lookup that takes a while to work out which property management tools apply, and whose answer includes `tool_reference` blocks.

Async tools on the Claude API let an application answer a custom tool call with a running result (`"status": "running"`) and send output afterward in late results. The `content` of both kinds follows the same rules as any `tool_result` block, with a single difference: neither can contain `tool_reference` blocks.

The lookup therefore can't deliver those blocks as a late result. The application waits until the tool has finished and then sends one final result, holding the `tool_reference` blocks, as the call's first result. Since the choice to go async is made per call, the group's other slow tools can keep using running results.